A trip-planning service written in Go might show Claude's answer as it is generated while also letting Claude call a flight-search tool. Done by hand, that means putting each message together from events and then executing its tool calls. The Claude API Go SDK can take over both tasks through its streaming tool runner, which is in beta. A runner comes from `client.Beta.Messages.NewToolRunnerStreaming`, and the application reads the streamed events by ranging over `runner.AllStreaming(ctx)`.